A contractor's appointment confirmation dialog for a hair salon begins by waiting for its connection at the outermost level of the script, outside any function. Inside the chat host, the script throws at that line.

The dialog is an MCP-app widget, which runs in a sandboxed iframe in a host such as Claude Desktop or claude.ai. Anthropic's `build-mcp-app` skill, from the `mcp-server-dev` plugin, records that top-level `await` throws in older iframe contexts. Its fix is to wrap the module body in an async IIFE, an async function that is invoked as soon as it is defined, so that every `await` sits inside a function:

```html
<script type="module">
/*__EXT_APPS_BUNDLE__*/
const { App } = globalThis.ExtApps;
(async () => {
  const app = new App({ name: "…", version: "…" }, {});
  // …
})();
</script>
```

The placeholder comment marks where the ext-apps library bundle is inlined, and the contractor's `await app.connect()` belongs inside the function.